An inventory tool written in Ruby calls `client.messages.create` everywhere. To try a feature of the Claude API that is still in beta, the developer adds the beta name to one of those existing calls, and it doesn't work.

The call is on the wrong path. In the Anthropic Ruby SDK, the `betas:` parameter, an array of beta header names, is only valid on `client.beta` methods such as `client.beta.messages.create`. The non-beta path, including `client.messages.create`, does not take it. The fix is to move that call under `client.beta`. This example turns on the task budgets beta:

```ruby
response = client.beta.messages.create(
  model: :"claude-opus-5-6",
  max_tokens: 16000,
  output_config: { task_budget: { type: :tokens, total: 64_000 } },
  tools: [...],
  messages: [...],
  betas: ["task-budgets-2026-03-13"]
)
```

Calls that use no beta feature can stay on `client.messages.create`.